Running `ant apply`, a command of the Anthropic CLI, syncs agent and environment definitions for Claude Managed Agents from version-controlled files. This is the recommended way to define both kinds of resource. The Anthropic Go SDK can also create them in code, through `client.Beta.Agents.New` and `client.Beta.Environments.New`, but those calls are for cases where the resources must be provisioned programmatically.

```bash
ant apply
```